After a vendor's defective castings turn up, a quality manager needs the investigation paperwork and a purchasing lead needs what it takes to find another foundry. Neither wants to dig through the other's material.

One run of the `supplier-escape-to-alternate-source` skill in the Claude for Manufacturing plugin produces two pages for these two audiences, as separate artifacts and not one page with two sections. Quality takes the corrective action record: the NCR (nonconformance report), the containment plan and the 8D corrective action report. Supply Chain takes the supplier signal and the sourcing package: the RFQ (request for quote), the missing-items list, and the candidate suppliers with any single-source risk flagged. The run also yields a cover email per supplier and, where parts reached a customer, a draft of the escape notification.